If an end customer's identifier is malformed when your code places it in the body of a Claude request on Amazon Bedrock, the request is rejected and the status is `400`. That identifier is the user profile ID, sent as `user_profile_id`. The rejection of malformed values applies to those Amazon Bedrock requests that are able to carry a user profile ID.